# Design Note: Distributing and Updating Policy Skills in Claude Code

**Context.** We want our policies to reach Claude as skills. A skill is a folder with a `SKILL.md` instruction file, and it makes institutional knowledge operational: instructions become explicit, version controlled, broadly applied, and centrally updated when a policy changes. The distribution method determines how a central update reaches engineers.

**Option A: in the repo.** The skill sits at `.claude/skills/<name>/` and ships with the code. Engineers get a new version when they pull the repo.

**Option B: through a plugin.** The skill is distributed organization-wide. Delivering a change means releasing a new version of the plugin and having an admin turn on auto-update. Auto-update is off by default for a marketplace we host ourselves, so that admin step has to be part of the rollout plan.

| | Repo skill | Plugin skill |
|---|---|---|
| Reach | Ships with the code | Organization-wide |
| Update path | Pull the repo | Release a version; admin enables auto-update |

**Change control under either option.** When a policy changes, the skill that encodes it changes too, and the policy owner signs off. The owner reviews skill changes the way code is reviewed. Skill invocations are logged in session traces, which gives us a record of when a skill was used.

**Decision.** A policy that concerns one codebase goes into that repo. A policy meant for the whole organization goes out through a plugin, with auto-update turned on by an admin.